An administrator who wants to shape Claude's responses for a whole organization across all Claude for Government products can write that guidance once on the admin portal's **Config** page. The text stays out of members' view in their apps. It steers replies without enforcing anything, so it should not be treated as a hard limit. Nothing is set by default. The field is **Organization instructions**, in the Claude behavior category.